**A quick helper for clearly defined fixes**

A mobile game studio wants a bot that picks up small, well-described bug tickets, writes a patch, and calls the studio's tools along the way. Developers want capable answers without a long wait, and no ticket requires hours of autonomous work.

Claude Sonnet 5.6 is the Claude model to consider first. It is the starting choice when an application needs speed and capability for well-scoped coding, agent, and enterprise workloads. Example use cases are:

- Bug fixes
- Targeted code generation
- Data analysis
- Content creation
- Visual understanding
- Agentic tool use

The bot covers bug fixes, targeted code generation, and agentic tool use. The studio builds it on Claude Sonnet 5.6 and tests with real tickets. For a multihour autonomous coding agent or large-scale refactoring, the suggested starting model would be Claude Opus 5.6.